A 50-row cap on query results affects how a seller's change report closes. If every query stayed under it, the report finishes by counting accounts and champions with no change. Should even one query reach the cap, that count cannot be worked out, so the closing "No change" line is left off. Claude is given this rule by the watchlist skill in the partner-built Common Room plugin.